While drafting a protocol, a feasibility strategist named Tomás wants to know which hospitals and clinics are likely to meet his enrollment goals. A colleague at another company gets this kind of prediction through Claude, and Tomás wonders whether his own Medidata login is enough.

The feature he has heard about is Site Ranking, a service of the Medidata connector in Claude that predicts which sites align with enrollment goals during protocol or study planning. A platform login alone does not unlock it. Access is limited to subscribed customers of Medidata's Intelligent Trials/Study Feasibility application, and their subscription access must match any queries they make. Tomás should confirm that his company holds that subscription and that it matches what he plans to ask. Without it, he can still use the connector's Platform Help service, which is open to all Medidata platform users.